In Claude for Manufacturing, the root-cause-capa skill demands that the numbers of the statistical process control (SPC) chart be printed every time. Five rows are required in the figures block:

1. the centreline
2. the UCL (upper control limit)
3. the LCL (lower control limit)
4. the basis: individuals or X-bar, n points, which runs
5. the run rule with its result

They appear even when nothing drifted. The skill's reason is that the numbers are the evidence that the check ran.